Over a year, a platform engineer named Tomás turned every code review complaint into an automatic block in Claude Code. His team now has about forty of them, some trigger on legitimate work, and nobody remembers who owns half.

Those blocks are hooks and deny rules, the configuration that Claude Code applies itself instead of leaving the decision to the model. The set should stay small at any scope, whether personal, repo or organization. Every hook and deny rule will occasionally fire when it shouldn't, and someone has to maintain each one. At forty, most are probably preferences Claude could have weighed on its own.

Tomás can sort his list by asking which rules have zero exceptions. `Never read .env` stays a deny rule. `Prefer named exports` has plenty of exceptions, so it moves to `CLAUDE.md`, where Claude treats it as a guideline and may decide it doesn't apply.